Running out of JSON output schema compilation time produces different HTTP statuses on different platforms. The limit concerns Claude Opus 5.6 and Claude Sonnet 5.6, where each organization has a share of compilation time. Code written for the Claude API sees a 429 once the share is exhausted. A handler that watches only for 429 will miss the case on Amazon Bedrock and Vertex AI, where the status is 529.